Lena runs a reading group and wants her email assistant, a fork of the email agent demo in anthropics/claude-agent-sdk-demos, to collect book suggestions from incoming mail, show them, and let her approve one. None of the demo's example use cases covers books.

Two benefits listed in the demo's UI State and Components Specification apply. Extensibility means that users can add new state types and components easily. Composability means that actions, listeners and components work together. Lena defines her own UI state, the persistent data that components render, with a TypeScript template:

```typescript
interface BookState { books: string[] }

export const config: UIStateTemplate<BookState> = {
  id: "book_suggestions",
  name: "Book Suggestions",
  initialState: { books: [] }
};
```

A listener fills the state with `uiState.set`, a React component whose `stateId` is `"book_suggestions"` displays it, and the component triggers her approval action through `onAction`.